A mood-journal app splits each entry on spaces and treats the result as the amount of input Claude handles. Entries are full of hyphenated phrases, accented names, and unusual symbols, and the developer begins to doubt that splitting on spaces reflects anything real.

The doubt is justified. A language model works in tokens, its smallest individual units, and a token is not always a whole word. It can correspond to a word, a subword (part of a word), a character, or even a byte in the case of Unicode. A word count is therefore a different measurement from a token count.

For Claude, how many characters a token represents depends on the model and the language. The developer drops the space-splitting estimate and uses token counting with the model the journal runs on, which gives exact counts.